A buy-side analyst who keeps her own model wants to see, on a note's first page, how far the author's forecasts moved after the quarter.

The earnings-analysis skill's report template (earnings-reviewer plugin, anthropics/financial-services, Anthropic's GitHub repository) ends page 1 with an Updated Financial Estimates table. For one fiscal year it shows the old estimate, the new estimate and the change, and it adds the new estimate for the following year:

```
                     FY2024E (OLD)  FY2024E (NEW)  Change  FY2025E (NEW)
Revenue ($M)         XX,XXX         XX,XXX         +X%     XX,XXX
Revenue Growth (%)   X.X%           X.X%           +XXbps  X.X%
```

The seven rows are revenue, revenue growth, gross margin, EBITDA, EBITDA margin, adjusted EPS and P/E. Changes in the growth rate and the margins are in basis points (bps). A note beneath explains that "E" means estimate and dates the old estimates to the prior report.